Before committing to a design, a team lead at a logistics firm wants one mail script to set off another, a dry-run mode for trying scripts out, and a record of how often each one fired. He assumes these are settings he has not found yet.

In the Claude Agent SDK email-agent demo (anthropics/claude-agent-sdk-demos), such scripts are listeners, TypeScript files that react to email or scheduled events. His wishes appear there only as future enhancements. The full list is listener categories or grouping, execution history and logs, conditional chaining (one listener triggering another), rate limiting for high-frequency events, a testing or simulation mode, analytics such as trigger counts and execution times, a user-level management UI, templates or a marketplace, multi-condition AND/OR filters, and custom event types.

His plan should not count on the demo for these features. Filtering is written inside each listener's `handler` function.